**We added a credential for one service to Claude Tag, thinking it would only apply to the channel we were testing in. Was that wrong?**

Yes, that assumption is mistaken. Claude Tag is the Claude app that works in Slack channels, and inside a channel its only way to sign in to a tool outside Slack is a Claude Tag connector. When you add the first credential for a service on the **Claude's connectors** tab, it goes live the moment you save it, and it is on in every workspace and every channel. It isn't confined to the channel you had in mind. If you want a connector to reach fewer places, work out where it should apply before you add it.